**Briefing: The First Full Migration, Weeks 5-8**

**Scope.** In the example timeline in Anthropic's Code Modernization Playbook, weeks 5-8 are when a team completes its first full system migration from on-premise servers to cloud. The target is production cutover by week 8, with the legacy system decommissioned.

**Work assigned to AI agents.** The playbook lists four tasks:
- translating code while preserving exact business logic;
- generating comprehensive test suites that cover edge cases found in production data;
- creating API wrappers for gradual transition;
- producing documentation that explains every transformation decision.

**Validation.** The phase calls for parallel run capabilities. In a parallel run, the modernized code operates alongside the legacy system, and the outputs of the two are compared.

**Listed challenges.** Teams address binary-to-structured data format conversions, transformations from sequential to relational data, and the reimplementation of procedural subroutines as modern services.

**Beyond code generation.** As general advice, separate from the timeline, the playbook recommends engaging AI as a thought partner in architectural discussions. It says agentic coding tools like Claude Code demonstrate particular strength in teaching concepts, debugging complex issues and supporting long-form thinking about system design. According to the playbook, such tools walk developers through the reasoning behind architectural decisions, so that teams understand why a change improves the system as well as what to change. It also says they enable newer developers to architect systems and perform modernizations without an expert-level understanding of the codebase.